**Q: I've been assuming each Claude skill is tied to exactly one MCP server. My workflow touches three different systems, so do I need three skills?**

One skill can cover all three. Anthropic's article "Extending Claude's capabilities with skills and MCP servers" (December 19, 2025) states that a single skill can coordinate multiple Model Context Protocol (MCP) servers at once. A skill holds the workflow instructions, and each MCP server supplies access to an external system. To illustrate, Anthropic describes a hypothetical technical competitive analysis skill. Such a skill might search Google Drive for internal research, pull competitor repos from GitHub, and gather market data via web search. Anthropic calls this separation composable, noting that existing skills can incorporate a newly added connection.